**Q: Our system prompt has piled up rules over several model upgrades, and I suspect half of them are just slowing things down now. How would we find those, and who should be doing the checking?**

Anthropic's October 22, 2026 article on folding subagents suggests running the `/claude-api prompt-audit` skill on your system prompts. The aim is to find rules that were added for an earlier model and are now making the agent slower or more rigid. The checking doesn't have to stop at the system prompt. Each team's DRI, the person who owns that team's skills, can also run prompt-audit on the team's own skills and tool descriptions. The skill flags instructions written for older models and proposes its fixes as a diff.